A team configured with nothing but a `subagents` roster can still start dynamic workflow runs in Claude Managed Agents (beta), because type `multiagent_20261001` has them on by default. A run suits many-piece work such as repeating one step across many items. Normally they are kept on: enable them explicitly and tell the agent when to use them, for example "For a change across many files, start a workflow run that reviews them in parallel" in `system`. Where runs are unwanted or the agent's cost must stay down, the value that stops them is `{"type": "disabled"}` on `workflows`.